Verifying the Access Transparency transparency logs (beta) of three enrolled child organizations with a single parent-organization-level key takes separate Compliance API requests for each child, because one request never reads more than one log. Every such request must identify the child by its organization UUID or its `org_...` tagged ID. An organization-level key is simpler: it reads its own log, naming the organization is optional, and only its own organization is a valid value. In both cases the identifier goes in the `organization_id` query parameter.